**What belongs in the pipeline after a refactor by Claude?**

*Designing an automated refactoring job: `claude-opus-5-6` edits files through the text editor tool, then we commit. We already back up files and enforce unique matches. Is anything missing before the commit?*

Verification is missing. After Claude changes a file with the Claude API's text editor tool (`str_replace_based_edit_tool`), verify the change by running tests or checking that the code still works as expected. Backups let you recover from a mistake, and unique matching keeps a replacement to one location, but neither one tests the edited code.

Add a step between the edit and the commit. Run the project's tests if it has them, or apply another check. For Python files, parsing the edited file with `ast.parse` catches syntax errors.